Asking questions of observability data in plain language, and then keeping the results as something a team can reuse, is the job of one connector in the Claude marketplace. A finding from such a conversation can become a monitor, a saved search or an Investigation Report. The connector that does this is Bronto's, and it works by giving Claude access to the live telemetry held in the Bronto observability data platform.